Suppose an agent in a self-hosted Claude Managed Agents deployment wrote a report into `/workspace` on Wednesday, in a session created that day, and the database backup being restored dates from Monday. That report is deleted for good at a specific moment in the restore, even if idle cleanup was switched off in advance. The moment is the step that starts the sandboxes, either the sandbox chart's `helm upgrade` on Kubernetes or the full `docker compose up --build -d` on Docker Compose. Copy the session's files out before running either one.